**Q: I just kicked off `/claude-api cost-optimize` on my repo and expected a list of savings. What does it do first?**

It starts with Step 0, which settles three things before any cost lever gets sized. The first is scope, meaning which Claude API calls are being audited. The second is the quality bar, the eval or checks that show whether output got worse. The third is the baseline cost per task, the number that later savings are measured against. The answers come from your request and repository where possible, and from you where those are silent. All three appear at the top of the report. The baseline value may read "pending Step 1" at first, since Step 1 supplies the usage and token figures it can depend on.